Handing a coding task over to Claude calls for Anthropic's agentic coding tool, Claude Code. Building an agent of your own raises a hosting question instead. For an agent that lives in a process you operate, use the Claude Agent SDK. For one that runs on infrastructure Anthropic manages, use Claude Managed Agents.